# How to build traditional compaction with the Anthropic Python SDK

Traditional compaction summarizes a conversation once it reaches a token threshold. These steps follow `TraditionalCompactingChatSession` from the Claude Cookbook's "Session memory compaction" recipe, which requires Python 3.11 or higher and sets `MODEL = "claude-sonnet-4-6"`.

**1. Check the limit first.** `context_limit` defaults to 10000 tokens. At the top of `chat()`, the session compacts everything that precedes the new user message. The cookbook flags this timing as "NOT IDEAL!"

```python
if self.current_context_window_tokens >= self.context_limit:
    self.compact()
self.messages.append({"role": "user", "content": user_message})
```

**2. Update the count after each reply.** Input, cache-read and output tokens together approximate the context size. A `cache_read` above zero indicates that the prompt cache was used.

```python
cache_read = getattr(response.usage, "cache_read_input_tokens", 0) or 0
total_input = response.usage.input_tokens + cache_read
self.current_context_window_tokens = total_input + response.usage.output_tokens
```

**3. Request the summary in `compact()`.** Pass the same system prompt as the chat calls so both share the cache. `add_cache_control()` is the recipe's helper that converts messages to text blocks and marks the last user message with `{"type": "ephemeral"}`. `SESSION_MEMORY_PROMPT` is the summarizing instruction.

```python
response = client.messages.create(
    model=MODEL,
    max_tokens=5000,
    system=self.system_message,
    messages=add_cache_control(self.messages)
    + [{"role": "user", "content": SESSION_MEMORY_PROMPT}],
)
```

**4. Drop the analysis.** The prompt asks for reasoning inside `<think>` tags, which session memory does not need. The helper `remove_thinking_blocks()` returns the cleaned text and the removed text. Subtracting a quarter of the removed characters from the output tokens gives a rough summary size.

```python
self.summary, removed_text = remove_thinking_blocks(response.content[0].text)
approximate_summary_tokens = response.usage.output_tokens - round(len(removed_text) / 4)
```